In Tome's AI sales assistant, Claude analyzes account data and generates four outputs, according to Anthropic's case study. It writes a concise summary of the target account. It identifies the account's key strategic initiatives. It recommends how to position the product based on those initiatives. Finally, it suggests key decision makers to contact.